**No guessing about unopened code**

A developer asks a Claude coding agent why a function in `parser.py` returns early, and wants an answer drawn from the file itself. Three rules secure that: no speculation about code Claude has not opened, mandatory reading of any file the user mentions, and study of the relevant files ahead of codebase answers. The last rule is worded like this:

```text
Make sure to investigate and read relevant
files BEFORE answering questions about the codebase.
```

Anthropic packages all three for current Claude models (Claude 4.6 and later, Claude Haiku 4.5) in a sample prompt tagged `<investigate_before_answering>`.